**Most of my Claude Haiku 5.5 prompt is cached, so a 120,000-token conversation should still be cheap, shouldn't it?**

Cached tokens don't keep you under the long-context line. With Claude Haiku 5.5 on the Messages API, cache reads and cache writes both count toward the 100,000-token mark. Once the prompt passes it, every token of the request costs 5 times as much. That covers the whole request, output included, and not only the tokens beyond 100,000. At 120,000 tokens you're paying the higher rate.

The fix is to compact a long conversation between tasks, before its prompt passes 100,000 tokens. If you use compaction at a token threshold instead, lower its `trigger`, since the default of 150,000 sits above the mark.